**Odd one: a customer's outcome evaluation in Claude Managed Agents hit our token endpoint, and the grant showed the session's agent ID. Bug?**

That's the expected value. In a workload authorization grant (the short-lived JWT identifying an agent to your authorization server; beta, available by request), `agent_id` normally names the agent that makes the call. For an inline agent or an outcome evaluation, it holds the ID of the session's agent instead.

The `workspace` claim is tied to the session too. It holds the ID of the workspace that the session runs in, such as `wrkspc_01JwQvzr7rXLA5AGx3HKfFUJ`. Anthropic sets both claims, and you can narrow a customer's access policy by either `workspace` or `agent_id`.